# The thinking block binding error, for people who don't own the code

"The block is bound to a different conversation" is a 400 error from the Claude API. It means a thinking block failed preserved thinking's prefix check because the content before it is no longer the same, for example after the app's code changed it. If you meet it in an app that isn't yours, begin a new conversation and let the app's maintainer know about the error. Sending the same request again can't work.